A patch can resolve a security issue and still break the service it was meant to protect. One team reported this as the failure it saw most often: recommended patches leaned toward maximum restriction, cutting connections with other services and breaking the dependencies the service needed in order to work. The team's account is quoted in the patching step of Anthropic's guide to working with Claude Opus, "Using LLMs to secure source code."